An application built on Resumable Messages still gets a cheaper retry when a Claude model refuses and the request moves to another model, but it gets there by a different token. The `fallback_credit_token` parameter from the fallback credit beta on the Messages API isn't accepted on requests with `resumption` turned on. What carries the equivalent credit, billing the retry as if the conversation had started on the second model, is the resumption token.